A three-person digital agency has just signed a second bakery chain as a client. Henrik, who set up the first bakery's website chatbot, would like to start from that working setup and adjust it instead of building a new bot from nothing.

The agency runs its clients' bots on Chatbase, and the Chatbase MCP server lets Claude create, clone and update support agents. Chatbase's listing gives this very pattern as an example: one agent per store, brand or agency client. Claude can also configure each agent's actions and widgets. Henrik can ask Claude to clone the first bakery's agent, update the copy for the new chain, and configure its widget. The server's tool list includes `chatbase_create_agent`, `chatbase_clone_agent` and `chatbase_update_agent`. Claude works within the permissions he picked per resource when signing in.